Progress updates let an app on the Claude API keep users informed during tool use while Claude's reasoning stays hidden. Claude writes them between tool calls, and they are short. Their content is limited to two things: what Claude found and what comes next. An app can place them in a status line, which suits long agent tasks where users otherwise can't tell what is happening.